**`pause_turn`: the shape of the continuation request**

`pause_turn` means that a Claude Messages API server-tool loop reached its iteration limit. When the request doesn't enable Resumable Messages (beta), the continuation is a new request built in two steps. First, keep the earlier messages and append the response's `content`, unchanged, as an `assistant` message. A `server_tool_use` block that has no result block stays in that content. Second, send the request with the same `tools` as before, and place no user message after the `assistant` message.